A nonprofit fundraiser has a short to-do list, yet most of the names and projects in his work turn up in messages, email and meetings. He doubts that the list alone teaches Claude enough. The `start` skill in Anthropic's productivity plugin covers this with an optional comprehensive scan, which Claude offers after the task list has been decoded. The offer says that the scan takes longer but builds much richer context about people, projects and terms, and that the user can instead keep what exists and add context later.

If he accepts, Claude gathers data from available MCP sources, the connected tools it can read:

- **Chat:** recent messages, channels, DMs
- **Email:** sent messages, recipients
- **Documents:** recent docs, collaborators
- **Calendar:** meetings, attendees

From these it builds a braindump of the people, projects and terms it found.